A request such as "review this DPA", where DPA means Data Processing Agreement, has a dedicated component in the Privacy Legal plugin on the Claude marketplace. The agreement is checked against the user's DPA playbook, and the user's role in it, controller or processor, is detected automatically so that the right half of the playbook is applied. The component that does this work is dpa-review.